A crossword-clue generator gets variety by turning up a randomness setting, starts each reply with an opening brace it writes itself, and insists that the model call its `submit_clue` function. The developer wants to try Claude Fable 5.1 or Claude Fable 5.2 and asks which habits survive.

None of the three does. Neither model accepts sampling parameters or prefill (supplying the start of the reply). Forced tool use, meaning `tool_choice` set to `any` or `tool`, returns a 400. Thinking is always on, and effort defaults to `high`.

The sizing numbers are the same on both: 1M context, 128K max output and a 512-token cache minimum, so his 300-token instruction block is too short to cache alone. They also use the same tokenizer as Claude Fable 5, so token counts measured there still apply.